"Where does the browser actually run?" asks a developer whose app books public tennis courts through park websites. She has added Claude Platform's browser use tool to her request and assumed that pages would open somewhere on their own.

They don't. The browser use tool works through a browser that the developer's own application controls. Claude calls tools, for example a click, some typing, or a page-aware member tool such as `read_page` or `find`. The application drives its browser accordingly and returns screenshots or page state, which is how Claude sees the result.

So the booking app needs two pieces. One is a browser it can drive and report from. The other is the declaration in the `tools` array, which takes no `name`:

```json
{
  "tools": [{ "type": "browser_toolset_20260801" }]
}
```